Grace, a security reviewer, sees that the install page of her team's Linear agent is open to the internet with no sign-in. She asks what stops a stranger from adding the agent to their own organization and running it on the company's account.

The setup guide for the Linear × Claude Managed Agents quickstart acknowledges the risk. `/oauth/authorize` has no login, so anyone who can reach the server could install the agent in a Linear workspace they administer, and mentions there would run sessions on your Anthropic credentials. The gate therefore fails closed. With `LINEAR_ALLOWED_ORG_IDS` unset, the bridge serves only the first workspace to install. A later install from a different workspace gets a 403, its token is revoked, and its webhook events are ignored. The guide says to install your own workspace right after starting the server and to check that the log line names it.